**Checklist: adding a cloud platform to a Maven project that already uses the Anthropic Java SDK**

Use this list when a Java application that calls Claude needs to work through a cloud platform.

**1. Leave the base dependency where it is.** The `pom.xml` still needs this entry:

```xml
<dependency>
    <groupId>com.anthropic</groupId>
    <artifactId>anthropic-java</artifactId>
    <version>3.24.0</version>
</dependency>
```

A platform artifact is an addition. It sits beside `anthropic-java` as a second dependency and does not take its place.

**2. Pick the artifact that matches the platform.** There are five:

- `anthropic-java-vertex`
- `anthropic-java-bedrock`
- `anthropic-java-foundry`
- `anthropic-java-aws`, for Claude Platform on AWS
- `anthropic-java-google-cloud`, in beta, for Claude Models on Google Cloud (Anthropic managed)

**3. Read the names carefully.** `anthropic-java-aws` and `anthropic-java-bedrock` are separate artifacts, and so are `anthropic-java-google-cloud` and `anthropic-java-vertex`. A project on Claude Platform on AWS takes `anthropic-java-aws`.

**4. Match the versions.** With `anthropic-java` at `3.24.0`, the platform artifact is declared at `3.24.0` too. When one of the two numbers changes later, change the other in the same edit.

**5. Record the beta status.** If step 2 led to `anthropic-java-google-cloud`, tell reviewers that this artifact is in beta.

**6. Confirm the result.** The finished file holds two entries for the SDK, the base artifact and the platform artifact, with identical version numbers. A Gradle build follows the same rules, starting from `implementation("com.anthropic:anthropic-java:3.24.0")`.